**Q: Unresolved questions in a write-spec PRD: how are they organized?**

They go in the Open Questions section of the product requirements document, which holds questions that need answers before or during implementation. The `write-spec` skill, part of Anthropic's product-management plugin, tells Claude to mark each one in two ways. First, each question is tagged with who should answer it: engineering, design, legal, data or stakeholder. Second, blocking questions are distinguished from non-blocking ones. A blocking question must be answered before work starts, whereas a non-blocking question can be resolved during implementation. The skill adds that these questions should be genuinely open, so Claude is told to leave out any it can answer from context.